**No quiet downgrade from 🔴 to 🟢**

A processing activity rated 🔴 at triage must not slip to 🟢 unannounced when its Data Processing Agreement is reviewed; if the severity is lowered, the review has to say so and give the explanation. The upstream rating acts as a minimum under a cross-skill rule kept in `## Shared guardrails` of `~/.claude/plugins/config/claude-for-legal/privacy-legal/CLAUDE.md`. The skill that applies this severity floor to DPA work is `dpa-review`, from the privacy-legal plugin in Anthropic's claude-for-legal repository.